**I assumed `routes` in the MCP tunnel proxy config takes a list of objects, one per server. Now mcp-proxy exits with `cannot unmarshal !!seq into map[string]string`. Was I wrong?**

Yes, that assumption is the cause. mcp-proxy, Anthropic's proxy in an MCP tunnel deployment, exits with this error when `routes` is written as a YAML list. The troubleshooting guidance in the mcp-tunnels plugin's `/create-docker-mcp-tunnel` command says `routes` must be a map from subdomain to upstream URL, in the form `routes: { name: http://host:port }`. With the command's sample server, it looks like this:

```yaml
routes:
  echo: http://hello-mcp:9000
```

You can still serve several MCP servers: add one more key per subdomain to the same map instead of turning it into a list.